**Q: In a cloud session, Claude told me it stopped tracking my MCP task. In a chat last week, it said the server didn't know the task anymore. Same problem? Should I just rerun?**

They differ, and neither calls for an immediate rerun. An MCP task is a long tool call that runs as a job on an MCP server. In Claude Code cloud sessions and claude.ai chats:

- **Tracking stopped after failed status checks:** the job can still be running. Ask Claude to check it again. If no result follows, ask Claude to find the outcome with the server's other tools.
- **The server no longer knows the task:** the result may be lost. Have Claude find the outcome with the server's other tools before you run the job again.